**Request count shot up after I added progress reporting**

*Our build emits an event every few seconds, and I forward each one to Claude as a running tool result. Now we make far more Messages API calls. Expected?*

Yes. With async tools, a progress update is a late `tool_result` with `status: "running"`, and every update costs a request plus a response from Claude. Forwarding events one at a time pays that cost for each event.

Batch them. Collect whatever arrives between requests and send it as one `tool_result` block, with a line break between text outputs. A message should carry one result per call in any case, so several late outputs are joined into a single block with the `status` of the newest.